**Can "allow" in the JSON override exit code 2 in a Claude Code PreToolUse hook?**

*I thought valid JSON always beats the exit code. My hook returns `"allow"` but exits 2, and the tool call is still refused.*

Exit 2 is the case where JSON does not win. If a `PreToolUse` hook exits 2 and prints JSON that passes schema validation, Claude Code still reads the fields, but the run is a blocking error and the tool call stays blocked. Returning `"allow"` does not let the call through, and `continue: false` does not lift the block either. To let your JSON fields decide, exit 0 instead. Other events can handle the combination differently: on `Stop` and `SubagentStop`, `continue: false` takes precedence over exit code 2.